**Who decides which extensions an organization's users get**

An organization that wants to hand its people a ready set of connectors, skills, and plugins, and also wants a say over what those people add themselves, can do both in Claude Desktop on third-party (3P). The app works with MCP connectors, with skills, and with plugins. In a 3P deployment the administrator picks the extensions that come from the organization and sets the limits on user additions.